Microsoft Foundry identifies Claude Opus 5.6 in a request by deployment name: create a deployment of the model, then pass that deployment's name as the model ID. On Foundry the model is hosted only on Anthropic. This has a consequence for anyone migrating from Claude Opus 5.5, Claude Opus 5, Claude Opus 4.8, Claude Sonnet 5, Claude Sonnet 5.5 or Claude Sonnet 5.6: if the existing deployment is hosted on Azure, prompts are processed in a different place after the switch.